**Separating user-created skills from Anthropic-created skills in Terraform**

A configuration that needs only the skills Anthropic created, or only those that users created, can filter the listing in the public-beta Anthropic Terraform provider. The filter is the `source` string on the `anthropic_skills` data source, and it may be left out. Anthropic-created skills are selected with `"anthropic"`, and user-created ones with `"custom"`. Whichever value is given, skills from other sources are excluded from the result.

```hcl
data "anthropic_skills" "from_anthropic" {
  source = "anthropic"
}
```